For a team adopting @Claude for oncall work in Slack, the suggested order ends with review and begins with setup. Step 5 is a recurring self-review routine together with whatever other sweeps the team wants. Before it come supervised use of `incident-investigate` with a person alongside (step 4), status updates called sitreps during real incidents (step 3), the handoff between outgoing and incoming oncall (step 2), and setup through `oncall-init` (step 1). This five-step sequence is the "Suggested rollout" in the README of the claude-tag-oncall plugin.